**I've been assuming the Mixpanel connector lets Claude create tags but has nothing for renaming or removing them. Is that right? And what about data issues?**

That assumption is mistaken. The Mixpanel connector in the Claude marketplace lists three tag tools: Create-Tag, Rename-Tag and Delete-Tag, so renaming and deleting each have their own tool. For issues, there are two: Get-Issues and Dismiss-Issues. One more tool, Get-Lexicon-URL, relates to Mixpanel's Lexicon. Together these are six of the connector's 20 tools. The listing's description separately names managing Lexicon metadata and resolving data quality issues among the things users can do with the connector in Claude.